**One step on Compose, two on Kubernetes**

An operator who runs self-hosted Claude Managed Agents on Docker Compose gets files moving in and out of sandboxes simply by enabling the preview Files API. Someone doing the same on Kubernetes has a second task left. A team that launches its own workers must arrange a different method of data transfer for them. The separate Kubernetes task is called turning on copying.